**Model history: Claude API models from October 2024 to January 2025**

Within about three months, the Claude API added capabilities around one model while phasing out earlier generations. The dates help in understanding code written in that period.

On October 22, 2024, an upgraded Claude Sonnet 3.5 became available on the Claude API. Anthropic-defined computer use tools arrived that day for use with this new version of the model. The term "Anthropic-defined" marks tools whose definitions come from Anthropic.

PDF support followed a staged rollout. At its launch on November 1, 2024, it worked with the new Claude Sonnet 3.5. On November 13, 2024, coverage widened to all Claude Sonnet 3.5 models. The feature processes PDFs so that both text and visual content can be analyzed.

Tool workflows changed again on January 15, 2025, when it became possible to prefill Claude's response, that is, to write its beginning, while using tools.

Older models moved in the other direction, through two distinct events:

| Date | Event | Models |
|---|---|---|
| November 6, 2024 | Retired | Claude 1, Claude Instant |
| January 21, 2025 | Deprecation announced | Claude 2, Claude 2.1, Claude Sonnet 3 |

The January entry records an announcement of deprecation, whereas the November entry records an actual retirement. An application that needs to know which models are available can ask the Models API, which also validates model IDs.